A language-practice chat app shows a small clock icon beside each message until the agent has handled it. The developer notices that some things her app sends come back with an empty timestamp, while others have one straight away, and she suspects a bug.

This is expected in Claude Managed Agents. The `processed_at` field is an ISO 8601 timestamp set when an event finishes processing. On events sent to a session, it is `null` while the event is still queued behind earlier ones, so a `user.message` waiting its turn shows `null`.

Three event types are exceptions: `user.define_outcome`, `user.custom_tool_result` and `user.tool_result`. These are processed on receipt and echoed back with `processed_at` already filled in. Her clock icon can follow `processed_at` for learner messages, but for those three types there is no queued `null` state to display.